**How to receive audio and a transcript from Zoom RTMS**

These steps follow the RTMS media-types reference in the partner-built Zoom plugin for Claude. Zoom RTMS delivers meeting media as streams, and JavaScript code handles them through `RTMSManager`.

**1. Request both media types.** RTMS combines media types with bitwise OR. Audio is 1 and transcript is 8, so the combined value is 9.

```javascript
const mediaTypes = RTMSManager.MEDIA.AUDIO | RTMSManager.MEDIA.TRANSCRIPT;  // 9
```

**2. Set the audio parameters.** Each option is a numeric code. Sample rates are 8kHz (0), 16kHz (1), 32kHz (2) and 48kHz (3). Codecs are L16/PCM (1), G.711 (2), G.722 (3) and Opus (4). Channels are mono (1) or stereo (2), and the data option is mixed (1) or multi-stream (2). The recommended send rate is 20ms. Stereo works only with Opus. The plugin's example asks for 16kHz mono L16 as one mixed stream of all participants:

```javascript
const audioParams = {
  content_type: 1,  // MEDIA_CONTENT_TYPE_RTP
  sample_rate: 1,   // 16kHz
  channel: 1,       // Mono
  codec: 1,         // L16 (PCM)
  data_opt: 1,      // Mixed stream (all participants)
  send_rate: 20     // 20ms intervals
};
```

**3. Decide how the transcript language is chosen.** Transcription supports 36 languages. Language Identification, toggled by `enable_lid`, is on by default and switches languages automatically. To force one language, set `src_language` and also set `enable_lid: false`.

**4. Register the handlers.** The audio callback receives a `buffer` of PCM 16-bit samples, while the transcript callback receives `text` in its place. Both also receive `userName` and `timestamp`.

```javascript
RTMSManager.on('audio', ({ buffer, userName, timestamp }) => {
  transcriptionService.process(buffer);
});

RTMSManager.on('transcript', ({ text, userName, timestamp }) => {
  saveTranscript(userName, text);
});
```